**Q: Quick sanity check before I ship: our deploy agent on Claude Managed Agents keeps notes in a memory store, and I'd like it to jot the staging database password there too. Any downside?**

Yes, enough of one to rule it out. Memory stores (public beta) must never hold credentials, API keys or tokens. A memory persists across sessions and is handed back word for word in future contexts, so a password written once gets replayed into every later session that mounts the store. Give the agent the secret through a vault `environment_variable` credential instead. If it has already saved one, cleanup takes two steps: delete the memory, then redact the affected memory versions, the immutable snapshots recorded for each change.